`mp-integrate` is the wizard skill in the Mercado Pago plugin for Claude Code, one of four skills that the plugin's agent routes to. The Claude marketplace listing names ten products that the wizard covers: Checkout Pro, Checkout API, Bricks, QR Code, Point, Subscriptions, Marketplace, Wallet Connect, Payouts and SmartApps. Beyond those ten, the skill has a migration role, moving legacy Instore integrations to the Orders API.